**Timeline of an outbound connection through the Anthropic Sandbox Runtime (srt) proxy**

**Stage 1: the name is matched.** srt's allow and deny lists compare names. If a `network.deniedDomains` entry matches and has text in `network.deniedDomainReasons`, a client that authenticates to the proxy sees that text as the status phrase of the `403` answering its CONNECT, whatever the port. The `GIT_SSH_COMMAND` that srt injects is such a client. The phrase is cleaned and cut as in the violation line, with `?` replacing every non-ASCII character because clients interpret those differently in a status line.

**Stage 2: the name is resolved.** An allowed name proves little about its address: the party controlling a permitted name's DNS, or any label under a permitted wildcard, decides what it resolves to. Before dialing an allowed hostname directly, the proxy therefore resolves it, once.

**Stage 3: addresses are filtered.** This is the resolved-address check. Every address belonging to a denied set is dropped.

**Stage 4a: an address survives.** The proxy dials the address that passed the check. No second lookup takes place.

**Stage 4b: nothing survives.** The refusal looks like any other policy denial. HTTP and CONNECT clients receive `403` with the header `X-Proxy-Error: blocked-by-sandbox-runtime` and the reason in the body; for a CONNECT, the reason is the status phrase too. SOCKS clients receive "connection not allowed by ruleset".

**Stage 5: the refusal is recorded.** The violation store gains a line of this form:

```
deny network-outbound host:port (resolved to a loopback address)
```

The line names the class of address, such as loopback, link-local, this host's, cloud metadata, deny-listed or listed. The actual address appears only in the debug log.